**What exactly is in a Claude Agent SDK subagent's context when it starts?**

For a non-fork subagent, meaning one that starts fresh instead of copying the parent conversation, the context includes these items:

- Its own system prompt, from `AgentDefinition.prompt`.
- The prompt passed in the Agent tool call.
- The project CLAUDE.md, loaded via `settingSources`. An agent that sets `omitClaudeMd` starts without it; that field requires TypeScript Agent SDK v0.3.271 or later and is absent from the Python SDK.
- Tool definitions, either inherited from the parent or limited to the subset in `tools`, and filtered for background runs.
- The main session's extended thinking configuration.

The parent's full conversation history and system prompt aren't included.